An engineer who has to guide and approve every step can manage only a few tasks at once, and code quality and consistency vary. The suggested way out begins with settling files and tests with Claude up front and checking every edit and command. Next, Claude works in auto mode from `spec.md`, the requirements and design file, supported by shared skills, hooks and a well-kept `CLAUDE.md`. Last come parallel sessions in separate environments, bounded by limits and a clear definition of done. These are the Crawl, Walk and Run levels of Build in Anthropic's "The path to an AI-native SDLC".